**I want to override one of the headers the library adds by itself. Do I have to dig up the exact capitalisation it uses internally?**

No. With the `anthropic` Python SDK 1.x, header names are matched case-insensitively, and that matching covers the headers the SDK sets itself. Pass your header with the same name in any casing, through `default_headers`, `extra_headers`, `with_options(default_headers=...)` or `ANTHROPIC_CUSTOM_HEADERS`, and it replaces the SDK's header, because the later entry with a given name wins. The same rule works against you by accident, too. A custom header that shares a name with one of the SDK's own headers replaces it even when the capitalisation differs, so the two are not sent side by side.